**Q: I'm new to the Claude Code extension's new look in VS Code. What did 2.1.334 do to make output easier to read?**

Several kinds of output got a cleaner layout in the new look with Claude Code 2.1.334. In tool rows, JSON lists of records show as tables. Findings from the `/code-review` command get a row each, with a link to the file concerned. In lists, older models fold under "More models". For background work, a Show output link opens the live output along with Stop. So if an older model seems to have disappeared from the list, check under "More models", and if you want to watch or halt background work, use Show output.